**`send_message`, `wait_for_message` and `create_subagents`**

These three client-side tools coordinate the team in the Python Claude Cookbook recipe "Multi-agent teams under latency pressure and budgets", which takes them from the Async multi-agent orchestration cookbook. Every agent can use `send_message` and `wait_for_message`, both routed through an in-memory hub, and the lead agent can call `create_subagents` to spawn helpers. When a helper finishes, its final answer is delivered to the lead automatically. The hub also keeps the per-agent tool-call counts and the run's log.